**Case notes in Claude: allowed?**

Ask first, under the example nonprofit AI use policy in Claude Academy's tutorial. That means taking the use case to your policy owner before you begin. The same goes for other client-identifying information: names, service history, assessments and anything about minors.

For some programs, merely being known as a client is sensitive. The policy owner therefore makes a one-time call on whether client names are ask-first or entirely off-limits for the organization.

Check what the notes contain, too. Health and disability details stay out of Claude unless your organization has the HIPAA-ready version, which is available on Enterprise plans only and not on Team. Immigration status gets the same treatment as health details.